# Review comments on a draft Claude Code onboarding note

A teammate drafted this paragraph about Bash sandboxing in Claude Code:

```text
Run /sandbox once and it covers all your repos. Choose auto-allow
(also called auto mode). The sandbox makes everything secure, so
nothing Claude writes can affect your machine.
```

**Comment 1, on "covers all your repos".** The `/sandbox` command enables sandboxing for one project only. That project is the folder where you started Claude Code, or the git repository containing it, and the selected mode is saved in that project's `.claude/settings.local.json` file.

**Comment 2, on "also called auto mode".** Please remove this. Auto-allow is a sandbox mode that approves most sandboxed Bash commands. Auto mode is a separate thing, a permission mode where a classifier reviews Claude's actions. Their interaction also varies by version. From Claude Code v2.1.345 onward, auto-allow doesn't approve commands in auto mode. On versions before that, a command approved by auto-allow can skip the classifier.

**Comment 3, on "makes everything secure".** This overstates the feature. Bash sandboxing limits where Claude's shell commands can write and which websites and servers they can reach, but it isn't a security boundary.

**Comment 4, on "nothing Claude writes can affect your machine".** The draft recommends auto-allow, so it needs the matching warning. In that mode, Bash commands can modify or delete files without prompting in any folder that sandboxed commands can write to. A script written there can also end up running outside the sandbox later. Claude might ask to rerun it unsandboxed, or the reader might run it by hand.